**Briefing: three failures the k12-lesson-differentiation skill guards against**

Anthropic's `k12-lesson-differentiation` skill builds a teacher plan and three tier documents from one file, `differentiation.json`. Its output and revision instructions single out three ways the work can go wrong and tell Claude what to do about each.

**A silent fallback.** The skill's wording is direct: "If making the documents fails entirely, say so — don't silently fall back to chat." The teacher asked for editable, printable documents and is told plainly when they could not be made. Elsewhere the skill adds that such errors are phrased in teacher language, saying the documents couldn't be made instead of reporting that a script or JSON failed.

**Stale prose.** A revision can update the baseline while sentences across the set keep describing the earlier version. The skill identifies this as the most common consistency failure. Once `differentiation.json` has been edited, Claude re-reads each document and corrects any sentence that still carries the old context, the old names or the old numbers.

**Forked shared content.** A teacher may want a change on one tier only, such as the below-grade-level sheet. Splitting shared content into a separate version for that tier is forbidden, and the edit goes in that tier document's own blocks. Two constraints from the subject file, the reference for math, ELA, science or social studies, stay in force during such an edit. One is the R4 rules on below-level scaffolds with a density cap. The other is the R7 fade pattern, part of the rule on progressive scaffolding within a level.